**Knowing when a cached conversation prefix is obsolete**

A gateway that caches on a Claude Code conversation's prefix can release that entry after a compaction, because the earlier prefix stops being used once the conversation has been summarized. Claude Code signals the moment a single time, on the first main-conversation request after compacting, with a value of `manual`, `reactive`, or `auto` that matches the set used by `x-claude-code-compaction`. The signal is a gateway hint header, available from v2.1.273 and enabled at a custom base URL by `CLAUDE_CODE_GATEWAY_HINT_HEADERS=1`, named `x-claude-code-context-compacted`.